`POST /v1/user_profiles/{id}` updates a Claude API user profile, and with the `platform-efs-attestation-2026-11-05` beta it marks one of your customers as eligible for zero data retention (ZDR). In `policy_attestations`, set `efs_edc_20261119` to `{"type": "list", "eligibility_list_id": "elst_..."}`, using the ID of the version of Anthropic's eligibility list that you matched against. For a customer who meets criteria that Anthropic approved in writing, set it to `{"type": "policy"}` instead. Other keys in `policy_attestations` stay as they are.